Skill content scanning, the automated malicious-behavior check that Claude Enterprise offers for custom Agent Skills in claude.ai and Claude Cowork, leaves three areas uncovered. The first is the Claude API: anything uploaded through the Skills API (`/v1/skills`) goes unscanned, and that includes uploads made from the Claude Console. The second is the existing library, meaning Skills the organization already held at the moment scanning was turned on. The third is organizations with certain data handling configurations, for example customer-managed encryption keys (CMEK), zero data retention (ZDR) or HIPAA readiness.